# Worked Example: Reading a Get Agent Response

A call to the Claude API's beta Get Agent endpoint returns a `BetaManagedAgentsAgent` object, a Managed Agents `agent` tagged `"type": "agent"`. This walkthrough reads the example 200 response for an agent named "My First Agent".

Sixteen fields sit at the top level: `id`, `archived_at`, `created_at`, `description`, `execution_identity`, `mcp_servers`, `metadata`, `model`, `multiagent`, `name`, `skills`, `system`, `tools`, `type`, `updated_at` and `version`. For this agent, `archived_at` and `multiagent` are `null`, and `execution_identity` is `{"type": "service_account"}`.

Four of the nested fields, excerpted:

```json
{
  "model": {
    "id": "claude-opus-5-5",
    "effort": {"type": "low"},
    "inference_geo": "inference_geo",
    "speed": "standard"
  },
  "skills": [
    {"skill_id": "xlsx", "type": "anthropic", "version": "1"},
    {"skill_id": "skill_011CZkZFNu9hAbo3jZPRgTmx", "type": "custom", "version": "2"}
  ],
  "mcp_servers": [
    {"name": "example-mcp", "type": "url", "url": "https://example-server.modelcontextprotocol.io/sse"}
  ],
  "tools": [
    {
      "configs": [],
      "default_config": {"enabled": true, "permission_policy": {"type": "always_ask"}},
      "type": "agent_toolset_20260401"
    }
  ]
}
```

**Which model does the agent use?** `model` is an object, so the name `claude-opus-5-5` is found at `model.id`, next to `effort`, `inference_geo` and `speed`.

**Which skills does it have?** There are two. `xlsx` has type `anthropic`, and `skill_011CZkZFNu9hAbo3jZPRgTmx` has type `custom`. Their versions are quoted strings, whereas the agent's own `version` is the number `1`.

**Which MCP servers are listed?** One server, `example-mcp`, is described by a `name`, the type `url` and its `url`.

**Which tools?** A single toolset of type `agent_toolset_20260401` appears, with an empty `configs` array and a `default_config` that is enabled under the `always_ask` permission policy.